**Managing MCP servers, plans and sessions inside VS Code**

Enabling or disabling an MCP server, reconnecting it or handling its OAuth authentication can be done in VS Code without moving to the terminal: `/mcp` in the chat panel opens a native management dialog. Giving feedback on a plan works through comments added in a full markdown document view. Finding a session means using the spark icon in the activity bar, which lists every Claude Code session and opens sessions as full editors. All three capabilities arrived in Claude Code 2.1.70.